Before sharing his first Claude Code plugin with classmates, a computer science student wants to try it on his own machine and confirm that it really reaches the service it was built for.

The `mcp-integration` skill in the plugin-dev plugin (anthropics/claude-plugins-official) gives a five-step local testing procedure for plugins that bundle an MCP (Model Context Protocol) server:

1. Configure the MCP server in `.mcp.json`.
2. Install the plugin locally (`.claude-plugin/`).
3. Run `/mcp` to verify that the server appears.
4. Test tool calls in commands.
5. Check `claude --debug` logs for connection issues.

The `/mcp` command lists all servers, including plugin-provided ones, so step three shows whether his server is present. Step four exercises its tools, and the debug logs in step five help him trace connection problems.